`multiagent`, the field that makes an agent a coordinator in Claude Managed Agents (beta), must not be set on any agent that is placed in another coordinator's roster. Delegation is one level deep only. The platform enforces the rule instead of silently flattening the hierarchy: when a rostered agent has `multiagent` set, whether to `multiagent_20261001` or to the older `coordinator` type, the `agents.create()` or `agents.update()` call fails with a validation error.